**If I update a telemetry destination's trace settings and leave a field out, does that field reset to its default?**

No. In the Claude API's Telemetry Destinations endpoints, the trace settings that a create or update request sends are described by the `TelemetryDestinationTracesParams` object, and what happens to an omitted field depends on the kind of request. When you create a destination (an OpenTelemetry destination registered for your organization), any field you leave out takes its default. When you update an existing destination with `POST /v1/organizations/telemetry_destinations/{destination_id}`, any field you leave out keeps the value already stored. An update can therefore name only the trace settings you want to change, and the rest stay as they were.